A customer wrote to Dmitri's online shop insisting that her crypto payment had gone through, and she pasted a long string of letters and numbers as proof. Dmitri needed to know whether the payment had actually succeeded before shipping the order.

That string is a transaction hash, the identifier of a transaction on a blockchain, and the Etherscan connector for Claude can work from it. With the connector, Claude can fetch a transaction by hash and check its status and receipt. Four of its tools serve this job:

```
get_transaction_by_hash
get_transaction_status
get_transaction_receipt
get_transaction_receipt_status
```

Dmitri can paste the hash and ask Claude to pull the transaction and report its status. The Claude marketplace listing says results keep exact hashes, amounts and timestamps, so he can check the answer on Etherscan before packing the box.